**Disallowing a tool in a Claude Code plugin eval**

To disallow a tool when testing a plugin with an eval in Claude Code, both argument order and spelling matter. Write the target first and the option after it, and give the built-in tool's name exactly:

```
claude plugin eval <target> --disallow-tools <tool>
```

Those two corrections, target ahead of `--disallow-tools` and an exact built-in tool name, are the fix when `claude plugin eval` prints `cannot be disallowed`.